Presence and contacts features in the Zoom Windows Meeting SDK are found two steps below a root service. The last call is `GetPresenceHelper()`, which is made on the helper obtained from `GetNotificationServiceHelper()`, and that first call is made on `IAuthService`. The Zoom plugin's singleton hierarchy guide, part of a partner-built plugin in Anthropic's knowledge-work-plugins repository, lists this route in its "Settings & Pre-Meeting" table, so the path begins at `IAuthService` rather than at `IMeetingService`.

```
Presence/contacts:
IAuthService → GetNotificationServiceHelper() → GetPresenceHelper()
```